# Code review: GKE rollout of Claude apps gateway

**Change under review.** This change deploys Claude apps gateway, which forwards Claude Code model requests to Google Cloud's Agent Platform, on a GKE cluster with Workload Identity enabled. It adapts the Google Cloud example, which is not a supported production deployment. The author reports `403 PERMISSION_DENIED` from Agent Platform and plans an egress NetworkPolicy to silence a boot warning. The submitted script is:

```bash
kubectl create namespace claude-gateway
kubectl create serviceaccount gateway -n claude-gateway

gcloud iam service-accounts add-iam-policy-binding \
  "claude-gateway@${PROJECT_ID}.iam.gserviceaccount.com" \
  --role roles/iam.workloadIdentityUser \
  --member "serviceAccount:${PROJECT_ID}.svc.id.goog[claude-gateway/gateway]"
```

**Comment 1 (blocking).** The namespace, Kubernetes service account and role grant are right, but the binding is incomplete. For pods to inherit the Google service account's credentials, add the annotation:

```bash
kubectl annotate serviceaccount gateway -n claude-gateway \
  iam.gke.io/gcp-service-account="claude-gateway@${PROJECT_ID}.iam.gserviceaccount.com"
```

**Comment 2.** That `403 PERMISSION_DENIED` has two known causes. One is a runtime that isn't using the `claude-gateway` service account, fixed by binding Workload Identity here (on Cloud Run, by setting `--service-account`). The other is a model that isn't enabled in Model Garden for the project, so confirm that each Claude model is enabled there.

**Comment 3 (blocking).** Don't apply a policy that blocks `169.254.169.254`. That is the metadata server, and the pod must reach it for credentials. The warning says the endpoint is reachable and suggests an egress NetworkPolicy, but under Workload Identity it is expected.

**Comment 4.** The manifests should amount to a standard Deployment, a Service, and an internal Ingress of class `gce-internal`. Please confirm three settings: `serviceAccountName: gateway`, secrets mounted at `/secrets` by the Secret Manager CSI driver, and a readiness probe on `GET /readyz`.